# Two Roles for Claude in Notion: Everyday Features and Delegated Tasks

Notion is a collaborative AI workspace for teams and agents, with millions of users that range from individuals to Fortune 100 companies. Anthropic's case study, which classes Notion as a large North American software company, shows Claude serving there in two ways.

| | Everyday AI features | Agent orchestration |
|---|---|---|
| Purpose | Writing, searching and automating data entry | Delegating open-ended, complex tasks |
| What the user works with | AI Writer, Autofill, Enterprise Search | A task moved to "ready to start," which makes Notion invoke a Claude session |
| Information used | Enterprise Search draws on the entire knowledge base and connected apps | Connected pages, design systems, API docs, product requirements documents |

Among the everyday features, AI Writer helps people create and refine content, Autofill populates database fields automatically, and Enterprise Search answers questions about anything in a workspace. Co-founder Simon Last said Notion integrated its retrieval system throughout the platform, writing assistance included.

The orchestration side runs on Claude Managed Agents, Anthropic's APIs for building and deploying cloud-hosted agents. Product Manager Eric Liu said Notion integrated it for its ability to handle long-running sessions, manage memory and deliver high-quality outputs over time, so users can hand off anything from coding to slides and spreadsheets without leaving Notion.

Liu also distinguished Claude from Notion's own agent: "Our agent is good at using Notion, but it's not the best at coding, and Claude is very good at that." Files beyond Notion pages matter too, and he said Claude is really good at generating "that long tail of artifacts." He described starting 30 prototype tasks at once, leaving, and coming back to find every one completed.